**The "no list price" error when creating a budgeted session**

A session budget in Claude Managed Agents (beta) can track only consumption that the platform is able to price. Creating a budgeted session fails with a 400 error, which says that no list price is available for the model, when any of these uses a model lacking a public list price:

* the session's agent
* an agent in the `predefined_agents` list of `subagents` or of `workflows`
* the advisor set in the agent's multiagent configuration